To get back to the Claude Code session behind a particular pull request, start from either the PR's number or its URL. With the URL, paste it into the search of the `/resume` picker. With the number, launch Claude Code as `claude --from-pr 1234`, substituting your own PR number for 1234, and the session picker appears already filtered to the sessions linked to that PR.